**Q: When an MCP server rejects my request because the user has to authorize something first, where in the error do I find the link? And could a form show up there instead?**

Look in the `error.data.elicitations` array. MCP proposal SEP-1036 (created 2025-07-22) shows a `URLElicitationRequiredError` like this:

```json
{
  "jsonrpc": "2.0",
  "id": 2,
  "error": {
    "code": -32042,
    "message": "This request requires more information.",
    "data": {
      "elicitations": [
        {
          "mode": "url",
          "elicitationId": "550e8400-e29b-41d4-a716-446655440000",
          "url": "https://oauth.example.com/authorize?client_id=abc123&response_type=code&...",
          "message": "Authorization is required to access your Example Co files."
        }
      ]
    }
  }
}
```

A form cannot appear there. Every elicitation in the error MUST be URL mode, which directs the user to an external URL, and MUST include an `elicitationId`. SEP-1036 is a Final historical record; the current MCP specification is authoritative.